**Sign-off checklist: closing an MCP tunnel compromise on Helm or Argo CD**

An incident lead can walk through these items with the engineer before closing a compromise of an MCP tunnel in Claude Enterprise. Commands assume the install name `mcp-tunnel` and must run in the install's own cluster context, under its own name.

- [ ] **Anthropic was told.** The Anthropic account team was contacted, and the report named any revoke that failed.

- [ ] **Secrets were inventoried** with `kubectl -n mcp-tunnel get secrets`. Setup stores the certificate authority (CA) and server certificate in `mcp-tunnel`. Tokens are in `tunnel-connect` (connect token) and `tunnel-setup` (setup token). Your own CA is in `tunnel-ca`, and your own server certificate is in `tunnel-tls`. A name differs if a connect token or your own CA was replaced.

- [ ] **The delete command was edited** to name each Secret found, and the result was checked:

  ```bash
  kubectl -n mcp-tunnel delete secret mcp-tunnel tunnel-connect
  kubectl -n mcp-tunnel get pods,secrets
  ```

  The list held nothing from the old install except renewal pods that stay on Argo CD.

- [ ] **No failed setup Job remained.** Where the Job or its pods were left, this removed the Job and its objects:

  ```bash
  kubectl delete job,sa,role,rolebinding,netpol -n mcp-tunnel \
    --field-selector metadata.name=mcp-tunnel-setup
  ```

  On Argo CD, any object that stayed had its `argocd.argoproj.io/hook-finalizer` finalizer removed, for example with `kubectl edit`.

- [ ] **Kept Helm values were updated** once the Owner had created the new tunnel and before the install: `tunnel.id` and `tunnel.domain` changed, and `tunnel.connectTokenSecret` names the new token's Secret.

- [ ] **Argo CD is back to normal.** The changes were made in the Application under its existing name, with `setup.skip: false`. The recorded earlier value and automated sync were restored after the first successful sync.